**`anthropic_api_key` input of the Claude Code GitHub Action**

`anthropic_api_key` passes a Claude API key to the Claude Code GitHub Action. Store the key as a GitHub Secret and never commit it:

```yaml
- uses: anthropics/claude-code-action@v1
  with:
    anthropic_api_key: ${{ secrets.ANTHROPIC_API_KEY }}
```

The input is required for the Claude API, except when you use `claude_code_oauth_token` or workload identity federation. Amazon Bedrock, Google Cloud's Agent Platform, and Microsoft Foundry don't need it. With an LLM gateway, you set the credential in the step's `env` block.